A type list containing `null` replaces OpenAPI's `nullable` keyword in Claude structured outputs, where `nullable` returns a 400 error. For a string that may be null, write:

```json
{ "type": ["string", "null"] }
```

A schema that has `enum`, `const`, or `allOf` takes a different form: it becomes one branch of an `anyOf`, and `{"type": "null"}` becomes the other branch. Some rules and limits differ on Claude 5.5 and earlier models.